**One set of document Skills for the API and the interface**

Developers who generate workbooks, presentations or PDFs through the API with Claude's Excel, PowerPoint and PDF Skills are not using a separate set of Skills from the one at work in Claude's interface. The October 15, 2025 Claude Cookbook notebook "Claude Skills for financial applications" states that those very Skills enable Claude to produce professional financial documents right in the interface. The name of that interface capability is Claude Creates Files.